Packing checklists, stair surcharges and piano-handling steps have all gone into the one file that teaches Claude to prepare quotes for a moving company. The file is at 460 lines, and the developer is about to add a long chapter on storage units.

That file is the `SKILL.md` of an Agent Skill, and its body should stay under 500 lines for optimal performance. The time to split content into separate files is when the body approaches that limit, so the developer acts now, before the new chapter pushes it over. Once Claude loads `SKILL.md`, every token in it competes with conversation history and other context, while additional files are read only as needed. The specialized material moves out and pointers remain:

```markdown
**Pianos**: See [pianos.md](pianos.md)
**Storage units**: See [storage.md](storage.md)
```